The k12-lesson-differentiation skill, in Anthropic's anthropics/k12-teacher-skills repository, handles revisions on its Word path through `differentiation.json`, the file the documents are rendered from. Claude edits that file and then reruns the same command used for the first render:

```bash
bash scripts/render_all.sh differentiation.json "$OUTPUT_DIR"
```

Every document re-renders, and the skill describes this as instant. Claude is told never to edit a generated document directly.